**Q: OneLogin mapping fixed, full sync done. Now Claude says we're out of seats. How?**

Ghost accounts are a likely cause. These are the accounts first provisioned with the incorrect email; they can stay in the organization and hold seats that nobody can ever use. When they fill every contracted seat, new logins fail with an out-of-seats error even though the mapping is now correct. Contact Anthropic Support to have them deprovisioned. Once they are gone, people with the corrected email may need a new invitation or re-provisioning. This cleanup follows an email mismatch between SCIM provisioning and single sign-on, which affects Enterprise plans and Console organizations using SCIM.